**Clean inputs instead of raw user text**

Rather than sending raw user text to Claude, a developer on Apple platforms can reach the Claude API call already holding clean inputs. Anthropic gave the reason when it introduced its Swift package for calling Claude on June 8, 2026: Apple's Foundation Models framework hands back typed Swift values, and it produces them from annotations written as `@Generable`.